**Code review: a preflight script for publishing a Linked billing app**

A teammate proposed this Python helper to check redirect URIs before publishing a Linked billing app (Claude Platform OAuth, beta). It calls no Claude API and only compares hostnames.

```python
from urllib.parse import urlparse

LOCAL = {"localhost", "127.0.0.1", "::1"}  # urlparse drops the brackets from [::1]

def redirect_ok(uri, homepage):
    domain = urlparse(homepage).hostname.removeprefix("www.")
    host = urlparse(uri).hostname
    return host in LOCAL or host == domain or host.endswith("." + domain)
```

**Correct.** The function matches the publishing rule: a redirect URI belongs on the homepage's hostname, minus a leading `www.`, or on a subdomain of it. With a homepage of `https://www.example.com`, a URI on `auth.example.com` passes. URIs on `localhost`, `127.0.0.1` and `[::1]` are rightly exempt.

**Too strict in one case.** When domains that the organization already proved cover the homepage and every non-local redirect URI, those URIs can be off the homepage's domain. Accept a list of proven domains and pass the whole set if all are covered.

**Blind to the homepage itself.** A homepage on a hosting service's shared domain would go unnoticed here, yet it doesn't qualify. The domain must be the developer's own, with DNS records the developer can change unless the organization has proven it before. Print a reminder that the homepage is set on the **Appearance** tab or in the checklist's **Prove your domain** step.

**Not a full readiness check.** Publishing begins with **Submit for review** on the app's page in the Claude Console. Two blockers lie outside this script: unsaved changes on any of the app's tabs, and client authentication that isn't set up yet. List both as manual items in the output.